`anthropic.mcp.server.name` and `gen_ai.tool.name` are attributes of the `claude_code.tool` span in Claude Code's OpenTelemetry traces (beta), and they require Claude Code v2.1.300 or later. For a tool whose name has the form `mcp__<server>__<tool>`, the first attribute holds the `<server>` part and the second holds the `<tool>` part. For any other tool, `gen_ai.tool.name` has the same value as `tool_name`.